Duplicate checks in Xero should run at the level of documents and never at the level of lines. The reason is how Xero holds a purchase divided across categories: it stays one document, so its lines are pieces of the same transaction and cannot be duplicates of each other. Anthropic's month-end-prep skill, in the small-business plugin, notes in its gotchas reference that such a split is the document with a `line_item_cardinality` greater than 1.